Teams running several complex initiatives at once need unrelated details kept apart, so that, for example, client work does not blend into product launch planning. The Claude app handles this by giving every project a memory of its own. Anthropic says the boundaries between projects act as a safety guardrail containing sensitive conversations. The arrangement, part of the memory feature launched on September 11, 2025, is what Anthropic later called project-scoped memory.